**Troubleshooting: Sarcastic Tweets Get a "Positive" Label in a Claude Sentiment Prompt**

**Symptom.** A prompt asks Claude to classify tweets as "Positive" or "Negative", and a sarcastic tweet comes back labeled "Positive".

**Cause.** Sarcasm is a corner case for sentiment classification, because the surface wording points one way and the meaning points the other. Take the tweet "Yeah, sure, that was the best movie I've seen since 'Plan 9 from Outer Space'". The phrase "best movie" looks favorable. The comparison, however, is to a film famous as one of the worst ever made, so the tweet is actually negative.

**Fix.** Add examples, meaning sample inputs paired with their correct outputs, along with some context:

- A clearly positive pair: "Great game tonight!" → "Positive"
- A sarcastic pair: "Oh yeah, I really needed a flight delay tonight! Excellent!" → "Negative"
- An explanation of why sarcasm should be treated carefully

**Why use two examples?** Supplying multiple examples is called multi-shot prompting, as opposed to one-shot prompting, which supplies just one. Multi-shot is the approach to use when a prompt needs to handle various edge cases or show different types of valid responses. Both conditions are relevant here: sarcasm is an edge case, and the two pairs display both valid labels.

**Why not just lengthen the instructions?** A subtle requirement, such as recognizing praise that is not meant, can be hard to express in instructions alone. Examples show rather than tell. The flight delay tweet with its "Negative" label demonstrates the wanted handling directly, and direct demonstration makes a prompt much more reliable. The written context about sarcasm still belongs in the prompt, where it accompanies the two examples.